No changed command and no extra flags: that is the right rule when consistency is critical or steps must happen in a specific sequence. A Skill handling a database migration tells Claude to run precisely this and forbids alterations:

```bash
python scripts/migrate.py --verify --backup
```

Picture Claude as a robot crossing a narrow bridge with cliffs to the left and right, where a single safe route exists. Agent Skill authoring labels this approach low freedom, meaning a specific script with few or no parameters.